OTLP, short for OpenTelemetry Protocol, is the requirement that a tracing destination must meet to receive traces from the Claude API and the Anthropic SDK. Any platform that accepts OTLP can take in these traces, which record Messages API requests, tool uses, and Managed Agents sessions as spans, the individual steps of a request. Anthropic also names partner platforms such as Datadog, Langfuse, and Sentry, but they are examples of qualifying destinations. A platform outside that group works as long as it accepts OTLP.